**New to running our own Claude Code runners. Is there a built-in way for my wrapper script to see what's inside the session token?**

There is: the `self-hosted-runner decode-token` subcommand reads claims from the session JWT, the token whose `act` claim identifies who created the session. From a wrapper script, call it through the runner's binary:

```bash
"$CLAUDE_RUNNER_CLAUDE_BIN" self-hosted-runner decode-token
```

It looks for the token in three places, in this order: an argument, the `CLAUDE_CODE_SESSION_ACCESS_TOKEN` environment variable, then stdin. The runner already sets that variable for your wrapper, so no argument is needed there.

One exception applies. Behind a self-hosted Agent Proxy, `decode-token` needs a runner that registers directly. Claude Code self-hosted environments are in public beta on Team and Enterprise plans.